**Quick check: the AEO & AI Overview Optimizer plugin from Automations.app has no telemetry and no network client of its own, right?**

Right, according to its listing in the Claude plugin marketplace, which states: "Written guidance only; no built-in network client or telemetry." The plugin's 16 Agent Skills for AEO and Google AI Overviews consist of written guidance. Several of the skill descriptions refer to material that is supplied or already captured. `aio-answer-first-rewrite` works on a limited supplied page section, `aio-insights-query-opportunity` uses supplied Search Console Insights generative AI query groups, and `aio-attribution-verification` audits a captured AI Overview or AI Mode statement. The statement about the network client and telemetry is the listing's own claim about the plugin.